Current debt plus long-term debt should agree with the balance sheet, and interest computed in a debt schedule should agree with the income statement. Receivables, inventory and payables should likewise match their balance sheet figures, and the days metrics DSO (days sales outstanding), DIO (days inventory outstanding) and DPO (days payable outstanding) are flagged when outside normal ranges. These tests make up the debt schedule and working capital checks of the 3-statement-model skill in Anthropic's model-builder agent plugin.